**Q: I'm drawing an architecture diagram for Claude Desktop on Claude for Government and I'm not sure what goes in the virtual machine box. Do web fetches and connector calls happen in there?**

They belong outside that box. The agent loop, the built-in file tools, web fetch, and the connector client all run in the Claude Desktop application on the user's device. What goes inside the local virtual machine is narrower: the shell commands and model-written code that Claude runs in Cowork and in Chat's file-analysis steps. Code sessions need their own place on the diagram too, because they run on the workstation itself rather than in the virtual machine.